# First-day setup: getting a new laptop talking to the Claude API

A new developer needs one working credential for the Claude API. There are two standard ways to provide it, and they are also the standard fixes for a 401 `authentication_error`.

**Option 1: an API key in the environment.**

```bash
export ANTHROPIC_API_KEY="<your key>"
```

**Option 2: log in with the `ant` command-line tool.**

```bash
ant auth login
```

After logging in, create the SDK client with an empty constructor, passing no arguments.

**Look for leftovers.** Shell profiles copied from an old machine often set more than intended. If `ANTHROPIC_API_KEY` and `ANTHROPIC_AUTH_TOKEN` are both defined, the API key wins, and some older SDK major versions send both headers. An outdated key then produces a 401 even though the token is good. Remove whichever variable you do not mean to use, for example:

```bash
unset ANTHROPIC_API_KEY
```

**Read the first failure correctly.**

- *The Python or TypeScript SDK fails with no HTTP status.* With no credential at all, these SDKs stop before sending anything, so an error handler waiting for a 401 has nothing to catch.
- *A 401 comes back.* The request was sent and was rejected. The API returns this status when neither an `x-api-key` nor an `Authorization` header arrives, when the key's format is invalid, or when the key has been revoked or deleted.
- *A hand-written HTTP call with an OAuth token gets a 401.* Check which header holds the token. It belongs in `Authorization: Bearer <token>`, and sending it as `x-api-key` is rejected.